A developer adding a "quiet hours" switch to a smart-home assistant has learned that an operator instruction can be inserted partway through a Claude API conversation. He holds off, assuming that it needs a special header to opt in.

No beta header is required. A mid-conversation system message, a `{"role": "system", ...}` entry in `messages`, is sent with the regular `client.messages.create` call of the Anthropic Python SDK:

```python
import anthropic

client = anthropic.Anthropic()
response = client.messages.create(
    model=MODEL_ID,  # must support mid-conversation system messages
    max_tokens=16000,
    messages=[
        {"role": "user", "content": "What's on tomorrow's schedule?"},
        {"role": "system", "content": "Quiet hours are on: answer briefly."},
    ],
)
```

The condition that does apply concerns the model. `MODEL_ID` must name one that supports the feature, because unsupported models return a 400 error, `role 'system' is not supported on this model`.